# How to Revise a Draft Before It Goes to Slack

These steps apply the slack-messaging skill from the partner-built Slack plugin in anthropics/knowledge-work-plugins to an existing draft. They assume mrkdwn, the markup syntax that Slack uses in place of standard Markdown.

1. Move the main point to line one. Readers on mobile or in notifications often see only the first line, which is the skill's reason for leading with the most important information.

2. Check the length. The aim is 1-3 short paragraphs. A long message is a candidate for a Canvas, Slack's shareable formatted document.

3. Break up dense text by placing blank lines between distinct thoughts.

4. Convert any run of 3+ items into a list. A bulleted item is written `- item` or `• item`, and a numbered item is written `1. item`.

5. Mark key information with `*bold*`. The skill names four kinds that should stand out to someone scanning: names, dates, deadlines and action items.

6. Replace each header. A line like `## headers` is unsupported in Slack, and `*bold text*` on its own line does the job instead. Delete any `---`, because Slack does not render horizontal rules.

7. Rewrite each link. The Markdown pattern `[text](url)` becomes a URL and display text, separated by a pipe inside angle brackets:

```
<url|display text>
```

8. Confirm the code and quotations. Inline code is wrapped in single backticks, a code block in triple backticks, and quoted material follows the pattern `> text`.